The `skills` list in the Claude Agent SDK's init message shows the skills available in the session. A plugin skill that loaded should appear there with the correct namespace, meaning it is prefixed with its plugin's name. When a plugin skill doesn't work, print this list and look for it. In TypeScript:

```typescript
import { query } from "@anthropic-ai/claude-agent-sdk";

for await (const message of query({
  prompt: "Hello",
  options: { plugins: [{ type: "local", path: "./my-plugin" }] }
})) {
  if (message.type === "system" && message.subtype === "init") {
    console.log("Available skills:", message.skills);
  }
}
```